To keep servers identical, a radio broadcaster's operations lead loops every maintenance command over all machines. The next item in the queue reruns the initial configuration for the containers that let Claude reach the playlist scheduler, and there are two machines.

That loop is wrong for a Claude Enterprise MCP tunnel on Docker Compose. Run setup only on the first host. On an added host, meaning a machine joined to the install later, setup can add a second certificate authority (CA) to the tunnel and replace that host's certificate.

An added host uses its first host's CA. When it needs a server certificate, copy it from the first host, unless you use your own server certificate. Take the setup command out of the loop and run it from the first host's deployment directory, keeping `data/`. On research preview tunnels, this applies from release 3.0.0.